**Flaky cases in small Claude app evals**

A flaky case is an eval input whose result is inconsistent from one run to the next. Its influence on the score of a Claude-powered application's eval depends on how many other inputs surround it. When the set holds fewer than fifteen inputs, a single flaky case is enough to swing the score, so the number is an unreliable basis for judging a prompt, model or tool change. For that reason, the recommended size of a first eval begins at about fifteen inputs.